Staying under the Claude API's cap of 20 Agent Skills per request does not guarantee that the right one gets chosen. Every Skill, a packaged set of instructions, adds metadata to the system prompt: a name and a description. As these entries pile up they contend with one another, and a relevant Skill may be overlooked or the correct one passed over. The property at stake is called recall accuracy, and it is the reason to keep the loaded set small.